The `explain` skill, part of the Automation Anywhere Code plugin in the Claude marketplace, documents an Automation Anywhere Process and everything that Process calls. Its output is a full Process Design Document in markdown. The listing says the document is "written from the saved code alone" and that it covers the process flow and every decision.